**Our Claude API calls began failing with 400 today, and we haven't changed the payload. Wouldn't a spending problem show up as a 429?**

Not when it's a limit you configured yourself. Once usage reaches a spend limit that you set on your organization or on a workspace, the Claude API answers with a 400. That status therefore doesn't always point to a malformed request, and an unchanged payload is a good reason to check your spend limits.

One exception applies: spend limits on the Claude Code workspace can produce a 429 instead of a 400. Separately, the monthly spend cap of your organization's usage tier also returns a 429, so the status you see depends on which limit was reached.